The Usage page (platform.claude.com/spending/api-usage) and the Cost page (platform.claude.com/spending/cost) are in the Claude Console, and they show what a Claude Console organization uses and spends. The Analytics dashboard (claude.ai/analytics) is in claude.ai and serves the other kind of organization: it shows how people in a Claude Enterprise organization use Claude.